A program embedding a Linux sandbox needs to tell apart the reasons a wrap was refused, and the error's `.code` field is the place to look, not its message. In general a refusal means the configuration produced a profile the host is unable to run. Two codes, `command_too_long` and `nul_in_path`, can additionally be triggered by input the embedding program supplied. The field holds a `LinuxSandboxProfileErrorCode`, and the error carrying it is `LinuxSandboxProfileError`, which Anthropic Sandbox Runtime (srt) exports from the root of `@anthropic-ai/sandbox-runtime`.